When a pattern PDF fails to save, a knitting-pattern collector's browser automation produces a multi-line message with a stack trace. The developer has been copying it whole into the failure report for Claude, sometimes with a blank identifier.

Both habits break the limits on download entries in the browser use tool (`browser_toolset_20260801`). In the `state_changes` array of a `browser_state` block, `download_id` must be non-empty. Four fields, `download_id`, `url`, `path` and `error`, may each be at most 4,096 characters, and none may contain control characters or Unicode line or paragraph separators. Newlines count as control characters, so the trace has to become one line:

```json
{
  "type": "download_failed",
  "download_id": "dl-3",
  "url": "https://example.com/patterns/cable-scarf.pdf",
  "error": "Server closed the connection"
}
```

Passing these checks doesn't make a value safe: `url`, `path` and `error` render into text Claude reads and remain untrusted.